**Q: How does Panther's AI agent change an analyst's day?**

Anthropic's case study on Panther, a cloud security monitoring platform, describes two effects of the AI agent, which is powered by Claude in Amazon Bedrock. First, the agent recognizes patterns that analysts might miss. Second, it removes what the case study calls the "mental context-switching tax," the burden analysts carry when they pivot between tools to triage an alert. With that analysis running at machine speed, the case study says, security teams can focus on strategic threat hunting and incident response, areas where it describes human intuition and creativity as irreplaceable.